**Strict sandbox mode and Claude's iOS Simulator tools**

Strict sandbox mode limits what Claude can do with the iOS Simulator pane, a public beta feature of Claude Code Desktop on macOS that shows your app running beside the conversation. When strict sandbox mode and Bash sandboxing are both on in your user, project, or local settings, Claude's simulator tools refuse three actions: building the app, running it, and opening a URL on the simulated device. The reason for the block is that each of these actions would run on your Mac outside the sandbox.